Two early signs show that Claude Code is catching on in a team. The first is a few reactions or replies plus at least one question, after a champion opens a channel, pins the Quickstart and posts two or three examples with their prompts. The second is an example posted by another colleague, after the champion launches a weekly show-and-tell thread, answers all questions in public and shares a custom skill or a snippet of `CLAUDE.md`, the file holding team conventions. These are Weeks 1 and 2 of the Claude Code champion kit's thirty-day playbook, which teams may adjust to their context.